**What changed for Anthropic's consumer users on May 1, 2024**

May 1, 2024 was the effective date of a revision to the terms covering Anthropic's consumer services, a group that includes Claude Pro. The document that was revised is called the Consumer Terms of Service. Anthropic published only a high-level summary in its Help Center and recommended that users go through the complete updated text themselves.